Managing the change that AI brings to a life sciences organization calls for someone to clear organizational obstacles, which is the job of a C-suite sponsor. It also takes functional leaders who know operations, technology executives who understand what implementation requires, finance representatives who follow budgets and return on investment (ROI), and legal or compliance leaders able to set governance. Anthropic's Enterprise AI Transformation Guide for Life Sciences gathers these roles in one group with real authority to decide, the AI steering committee.